**I built an in-process MCP server in TypeScript with several tools, and one of them has just vanished from the list. The others work fine. Why would a single tool go missing?**

Look at that tool's input schema. In the TypeScript Claude Agent SDK, a server created with `createSdkMcpServer()` leaves a tool out of its tool list when the tool's input schema can't be converted to JSON Schema.

The SDK emits a warning at the point where it drops the tool. Under Node.js this is a process warning with the code `CLAUDE_SDK_MCP_TOOL_SCHEMA_UNCONVERTIBLE`, so search your output for that code. Versions before TypeScript Agent SDK v0.3.286 behaved differently: the whole tool listing failed, without this warning.